Jun has collected a user's choices in his trip-planning agent and is unsure what his handler should hand back, since it has only ever approved or refused actions.

The Claude Agent SDK carries answers in an allow result. When the `canUseTool` callback (`can_use_tool` in Python) handles `AskUserQuestion`, the tool that Claude uses for clarifying questions, it allows the call with an updated input holding both the original `questions` and the `answers`. In Python:

```python
return PermissionResultAllow(
    updated_input={
        "questions": input_data.get("questions", []),
        "answers": {"How should I format the output?": "Summary"},
    }
)
```

In TypeScript:

```typescript
return {
  behavior: "allow",
  updatedInput: {
    questions: input.questions,
    answers: { "How should I format the output?": "Summary" }
  }
};
```

Jun passes the original `questions` array through because it is required for tool processing. Keys in `answers` are question texts, and values are the selected labels.